A small company builds a grant-writing assistant on Claude. Its Google Cloud KMS key shows **Connected** in the Claude Console, and the founder assumes the job is finished. The workspace that serves the app has no key assigned yet.

On Claude Platform, a customer-managed encryption key (CMEK) is put to use by attaching it to a workspace, which is a step after adding and verifying. On the Data retention page:

1. Select the workspace from the dropdown menu at the top.
2. Under **Encryption key**, select the key and click **Save**.
3. Select the checkbox confirming that you have read the CMEK documentation, then click **Confirm**.

The message **Workspace settings updated.** appears. The workspace has to be one that retains data, and a new one is ideal because existing data stays under Anthropic's key. The attachment is permanent: the key can't be removed or replaced.